**Why recall can weaken before the context window is full**

A long-running agent built on Anthropic's API can have room left in its context window and still be getting less value from every token it holds. As more tokens fill the window, a model becomes less able to retrieve the information inside it accurately. This effect, identified through needle-in-a-haystack style benchmarking, is called context rot. It means that staying under the hard token limit does not by itself keep an agent's recall intact.